**Q: I've used the calculators on BiggerPockets.com for years. Am I right that the BiggerPockets plugin for Claude runs those same ones?**

Yes. The BiggerPockets plugin runs the same deal calculators that investors use on BiggerPockets.com, and there are seven of them:

- buy-and-hold rental
- BRRRR
- fix-and-flip
- wholesale
- rehab estimate
- mortgage payment
- the 70% rule

One condition applies to all seven: the deal calculators require BiggerPockets Pro or an active free Pro trial. A member with neither can still use the plugin's content search, which is open to all members, but cannot run the calculators.